Editing a shell startup file, running one test, and editing it back is how Ravi has been trying a colleague's Claude key on their tenant-support bot. The `ant` CLI has a shorter route. With `--api-key-stdin`, a key piped to the command overrides the usual one for that run alone, and his `ANTHROPIC_API_KEY` stays as it was.

```bash
echo "$COLLEAGUE_KEY" | ant models list --api-key-stdin
```

Piping matters if he also uses named profiles. The latest version of `ant` has a set of rules for API requests under a profile. They say which credentials `--profile` ignores, which base URL it uses, and when a signed-out or nonexistent profile makes requests fail. Those rules hold only when no key or token is piped to the command, so he shouldn't count on them during a piped run.